**Decision guide: which Claude Desktop feature fits the job**

This guide covers Claude Desktop version 4 or later, connected to Claude for Government. Start from what you need done.

| You need | Use | Condition |
|---|---|---|
| Current information | Web search | Your organization has turned it on |
| A summary of a PDF or text file | A file attachment | Add it with the plus button |
| One place for ongoing work | A project | Open it and type what you need |
| A finished file saved on your computer | Working in a folder | Not everyone has this |
| Software development | Code | Your organization provides it |

**Web search.** By default, Claude asks before every search and shows the search it wants to run. Select **Allow once** to run it, or turn it down.

**Attachments.** Claude reads the files you attach, such as PDFs and text files, so you can add one and ask for a summary.

**Projects.** A project holds your instructions along with folders for Claude to read, which suits work that you return to.

**Folders.** Select **Project or folder** under the message box and add a folder. Claude asks whether it may change files there, and you select **Allow**. Describe the outcome, such as a one-page summary saved in that folder, and Claude works through the steps on its own. If it needs another folder, it asks first by default.

**Code.** Select its icon at the top of the sidebar. Code works directly in whichever folder you open.